If a call can't be read in full, for instance because the terminal window is too short to display it, Claude Code will not let the user approve it from the `/permissions` review tab. That refusal dates from version 2.1.314, released on October 30, 2026, which also added footer text explaining what pressing Esc does to rows that are marked. The same release gave the tab its new name, Recently blocked.